Last week Sinead, a data engineer, debugged a pipeline with Claude in a quick session that belonged to no project. She needed one error message from it, and her habit was to scroll slowly through long transcripts because search saw only what was on screen.

Claude Desktop v1.13576.0, released on 2026-06-16, helped with both steps. It changed the Code sessions tab from "Projects" to "All sessions", which lists non-project sessions alongside project sessions. The tab also gained a multi-select Environment filter, so Sinead can choose several environments at once to narrow the list.

Once the session is open, find-in-page does the rest. The same release improved it to search the entire session transcript instead of only the text scrolled into view, and made the find bar reliably take keyboard focus when opened.